An office administrator at a landscaping firm is tidying the reference data in Zoho Books. Her list includes old customer entries, the catalogue of products and services, and the people who have accounts, and she wants to know what an automated setup could reach.

In the Claude marketplace, the Zoho Books plugin provides three groups of tools for these records:

- Contacts: `get_contact`, `list_contacts`, `delete_contact`
- Items: `get_item`, `create_item`, `delete_item`
- Users: `get_user`, `list_users`

The groups differ. The contact tools get, list and delete; the item tools get, create and delete; the user tools get and list. The plugin as a whole connects MCP to Zoho Books for automated billing and finance workflows. Anthropic advises using plugins only from developers one trusts, as it does not control which tools they make available.